**Q: How specific is the environment description in the Claude Code debugging prompt example from Anthropic's "Scaling agentic coding across your organization"? Just "Node app on a Mac"?**

It is far more exact than that. The guide's content-rich prompt example, which asks Claude Code to debug 500 errors on login, gives a version for each part of the sample setup:

- Operating system: macOS Sonoma 14.2.1
- Node.js version: v18.17.1
- npm version: 9.8.1
- Framework: Express.js v4.18.2
- Database: PostgreSQL 15.3

It then lists the key dependencies with their version ranges: `jsonwebtoken` ^9.0.2, `bcryptjs` ^2.4.3, `pg` ^8.11.3 and `express-rate-limit` ^6.10.0.